**Can I use the Activity Feed to alert an admin when someone asks for a connector, with the connector's name in the alert?**

You can detect the ask, but the event alone won't supply the name. When a member requests a connector in claude.ai, the Compliance API's Activity Feed records `admin_request_created`. Its actor is the member and its `request_type` is `enable_connector`. The connector isn't identified in that activity.

To see what has been requested, call `GET /v1/organizations/connector_requests` in the Admin API's Connectors API, which lists each connector that current members asked for. That API is in beta for Claude Enterprise, excludes organizations with HIPAA readiness enabled, and needs `anthropic-beta: ce-connectors-2026-09-16`. Reading the feed takes `read:compliance_activities` or `read:org_audit`.